**My agent clicks something, then spends another round trip asking for a screenshot. Can I hand Claude the picture along with the click result in the browser use tool?**

Yes. In the `browser_toolset_20260801` toolset, any result other than a tab-management result may also carry an `image` block. Typically this is a screenshot taken after the action, so Claude receives the outcome without a separate `screenshot` call. A `left_click` result can therefore hold both its text acknowledgment and an image.

The exceptions are `new_tab`, `list_tabs`, `switch_tab`, and `close_tab`, whose results must be exactly one `browser_state` block reporting tab information. When a turn contains several calls, attach your screenshot to the last result that isn't a tab-management call.